The two programmers at a regional theater's ticketing vendor face a pile of small, clearly defined jobs: repair a seat-map bug, write one export function, look for trends in season sales, draft show blurbs, and let an assistant call their booking tools. They want good answers without long waits.

Claude Sonnet 5.6 (`claude-sonnet-5-6` on the Claude API) is the model to consider. Anthropic positions it as the best combination of speed and intelligence, built for well-scoped coding, agent, and enterprise workloads. Its typical uses match their pile: bug fixes, targeted code generation, data analysis, content creation, and agentic tool use. Visual understanding is also on that list, which suits questions about seating charts.

Its comparative latency is rated Fast. That rating is relative to the current Claude lineup, and the real wait depends on prompt length, output length, and thinking effort.